A newsroom tool sends a long house style guide as the system prompt on each curl call to Claude. The guide is currently one plain string, and the developer would like it reused across calls but sees nowhere to attach a setting. Prompt caching in the Claude Messages API uses a `cache_control` marker that can be placed on a block. He therefore passes `system` as an array of text blocks and marks the block holding the shared prompt.

```bash
curl https://api.anthropic.com/v1/messages \
  -H "Content-Type: application/json" \
  -H "x-api-key: $ANTHROPIC_API_KEY" \
  -H "anthropic-version: 2026-10-21" \
  -d '{
    "model": "claude-opus-5-6",
    "max_tokens": 16000,
    "system": [
      {"type": "text", "text": "<large shared prompt...>", "cache_control": {"type": "ephemeral"}}
    ],
    "messages": [{"role": "user", "content": "Summarize the key points"}]
  }'
```

The style guide replaces the placeholder in `text`, and `"cache_control": {"type": "ephemeral"}` sits beside it in the same object.